A loop with a pause in it has been running since lunch. It belongs to a translation agency's developer, who is sending a backlog of product datasheets to Claude one call at a time and watching the terminal so that it doesn't stall.

High-volume PDF work is a job for the Message Batches API, which processes many PDFs in one request. In Python, the call is `client.messages.batches.create(requests=[...])` on an `anthropic.Anthropic()` client. Each datasheet becomes one entry in `requests`, with its own `custom_id` label and a `params` object holding `model`, `max_tokens` and `messages`.

The script's structure has to change, because batches process asynchronously. The translations are not ready at the moment the batch is created. The application submits the batch, checks its progress, and retrieves the results once processing has ended.